The Facebook Ads by Markifact plugin in the Claude marketplace includes three items. The first is a connector called Markifact, which connects to `api.markifact.com`. The other two are components named `facebook-ads`, for working with Facebook Ads through Markifact, and `getting-started`, for learning how to use the Markifact plugin.